**I'm new to protocol writing. What does the sample Schedule of Activities look like in the NIH/FDA template from Anthropic's healthcare repository?**

It is a grid with procedures as rows and visits as columns, from Screening to Visit 13 (Final). An X marks each visit where a procedure occurs. The rows include informed consent, demographics, medical history, randomization, administering the study intervention, concomitant medication review, physical exam, vital signs, performance status, hematology, serum chemistry, pregnancy test, EKG (as indicated), adverse event review and evaluation, radiologic/imaging assessment, other assessments (e.g., immunology assays, pharmacokinetic) and completing Case Report Forms (CRFs). The template, `FDA-Clinical-Protocol-Template.md` in the `clinical-trial-protocol` skill, provides this Section 1.3 schedule as an example that should be modified as appropriate.